An email upsert (one write that creates an account or updates the one with the same address) is conditional in Sign in with Claude (beta), and so is an authentication library's linking of accounts by email address. Either is acceptable only if it follows every rule of Step 5, where the user's account is created or linked. Those rules include comparing each returned address with the ID token's `email` claim in code.